**Picking effort for bug fixes and deeper reasoning in Claude Code**

A bug fix in an established codebase tends to involve edge cases and results that need checking. In Claude Code, the effort level (how much the model reasons) suited to that kind of task is `high`:

```text
/effort high
```

If you want Claude to reason more deeply still and can accept that it will use more tokens, the next level up is `xhigh`. Not every model supports it: on Opus 4.6, for instance, a request for `xhigh` runs as `high`.